**Worked example: a log-analysis agent on Amazon Bedrock**

A developer wants an agent that reads log files and remembers its findings between sessions. She uses Claude Managed Agents on Amazon Bedrock (beta) with the Python SDK:

```python
from anthropic import AnthropicBedrock

client = AnthropicBedrock()
```

Agents are under `client.beta.agents`, sessions under `client.beta.sessions`, and memory stores under `client.beta.memory_stores`.

**Sandbox.** With no environments API to call, she sets each session's `environment_id` to the Amazon Resource Name (ARN) of the sandbox for its tools. Her project's self-hosted environment ARN would run them on her own machine. She wants them in her AWS account, so she supplies her AgentCore Runtime's ARN. The ARN of one of its endpoints would also work.

**Logs.** There is nothing to upload through a Files API, because Amazon Bedrock doesn't have one. A new session names files and folders in the sandbox, or in Amazon S3 buckets when it uses AgentCore Runtime. Her logs are in S3, so the session names them there.

**Memory.** The store won't appear as a mounted directory. She adds `memory_toolset_20261030` to the agent's tools and accepts its default policy, `always_allow`, knowing that writes and deletes happen unapproved.

**A 400 error.** Her first draft names web fetch in the built-in agent toolset's `configs` to disable it. The request fails, since web search and web fetch are unavailable and naming either one is an error. She removes the entry.

**Approvals.** A call that waits for approval holds the session, with no time limit, until her client confirms or interrupts. Her client sends each confirmation separately and quickly, because a long wait can outlast the AgentCore Runtime container and its files.